**Q: Before I ship `between_tools` on Claude Sonnet 5.5, what combinations should my request validator block?**

`thinking: {type: "between_tools"}` is how Claude Sonnet 5.5 turns thinking off, and three kinds of combination return a 400 from the Claude API:

- Effort of `xhigh` or `max`. The message is `output_config.effort 'xhigh' is not supported when thinking is disabled on this model. Use effort 'high' or below, or enable thinking.`
- `display`, `budget_tokens` or `block_binding` sent beside it.
- A per-message effort change, reported as `messages.N: output_config.effort 'low' differs from the 'high' in effect before it; ...`

This shape passes all three checks, provided that effort stays the same across messages:

```json
{
  "thinking": {"type": "between_tools"},
  "output_config": {"effort": "high"}
}
```